No v2 write exists yet for Confluence labels, according to the confluence-api skill in Anthropic's claude-tag-plugins repository. Tagging content with a label such as `howto` therefore goes through the v1 API under `/rest/api/`, and so does taking the label off again, which is a `DELETE` with the `name` param. Both operations share one path, `/rest/api/content/{id}/label`, and the `POST` that adds labels sends an array body:

```
[{"prefix":"global","name":"howto"}]
```